A warehouse-robotics firm's script logs only "403" when a call is refused, and its developer has been swapping credentials by trial and error. Printing the response body would end the search, because a Compliance API call that exceeds the key's scopes (its permissions) reports what the key holds and what the endpoint accepts:

```json
{
  "error": {
    "type": "permission_error",
    "message": "Missing required scopes. Got: ['read:compliance_activities'] Needed one of: ['read:compliance_user_data', 'read:org_audit']"
  }
}
```

The list after `Got:` is the key's scopes. The list after `Needed one of:` is the set the endpoint accepts. Delete endpoints word the second part as `Needed: [...]`, so any log parser should handle both forms.

Here the key can read the Activity Feed only. Because Compliance Access Key scopes are immutable after creation, the fix is a new key with an accepted scope, followed by deleting the old one.